Claude Cowork's OpenTelemetry (OTEL) events are compatible with standard SIEM pipelines like Splunk and Cribl, where SIEM means security information and event management. The events also involve a shared user account identifier, which lets admins correlate OTEL events with Compliance API records. Anthropic described both properties on April 9, 2026, noting that OpenTelemetry is available on Team and Enterprise plans.